**Better prompt caching across users in print mode**

Improved cross-user prompt caching was the goal of one addition in Claude Code 2.1.98. The addition applies to print mode in Claude Code, the terminal-based coding agent made by Anthropic, and takes the form of a flag. Anyone who wants this caching improvement in print mode passes `--exclude-dynamic-system-prompt-sections`.